**Where Claude Code's auto-memory is stored**

Auto-memory, the Claude Code feature that automatically saves preferences, corrections and patterns between sessions, writes its memories to this location:

```
~/.claude/projects/<project>/memory/
```

There is one such directory per git repo root. Auto-memory is separate from two files that you maintain by hand: the user-level `~/.claude/CLAUDE.md` and the project-level `./CLAUDE.md`.